**What a Verification Portal application changes, and when**

A Verification Portal application is how an organization with no Anthropic account team seeks to use Claude Opus 5.6 under legacy zero data retention (Legacy ZDR), unless it already qualifies for Enterprise Frontier Safeguards. Submitting it doesn't ensure success, as not every applicant is approved. For an organization required to apply, the Legacy ZDR arrangement it already has covers the model only after Anthropic's approval.